A plant employee who looks up `PN-4471-B` must get a result, even after identifiers have been cleaned up for joining. To guarantee that, the normalized key is used for comparison while the identifier as the originating system wrote it is stored, displayed and never replaced. Both values sit side by side in the consolidated dataset. This is the first of two hard normalization rules in `join-keys.md`, part of Claude for Manufacturing's `data-consolidate` skill.